**Handover note: the database migration bot (async tools, Claude Messages API, Claude Haiku 5.5)**

You're inheriting a bot that runs on Claude Haiku 5.5 and has two custom tools. `backup_database` takes minutes, so it uses async tools: we reply at once with a `tool_result` whose `status` is `"running"` and send late results for the same call as the backup proceeds. `apply_migration` changes production data and needs a person's go-ahead. Three parts of the code look odd and should stay.

**The approval gate ignores some `user` messages.** Claude can end its turn during the backup, for instance by asking whether to apply the migration afterward. When the backup finishes, we deliver its result in a `user` message. That message comes from our code, so it never counts as the user approving a risky call. Claude may respond to it with tool calls or by ending the turn again. If it calls `apply_migration` at that point, the gate still requires the person's approval.

**Results and user text are never combined.** The general rule is to place a ready result before the user's text in one message. Claude Haiku 5.5 is the exception, because it more often disregards a late result that shares a message with the user's text. We send the result in its own request, hold the text, and send it after Claude's response.

**A closing result that seems redundant.** The backup's last log line can go out in a running result. We still end the call with a final result that has short `content`:

```json
{
  "type": "tool_result",
  "tool_use_id": "toolu_01",
  "content": "Job 12 has finished."
}
```

Without it, the call's latest result would keep saying `running`, and Claude might wait for a result that never arrives.